**Content Security Policy entries for Claude sign-up redirects**

A Content Security Policy with a `form-action` directive can stop the redirect that follows a form post in sign-up from your connector, part of the beta for signing in with Claude. The visible result is a browser that never leaves your page. If your policy has the directive, extend it with two entries: `https://auth.claude.com` and the origin of the `redirect_uri` that Claude uses.